Parent folders count when Claude Code checks permissions for shell commands injected by a skill that injects dynamic context. The command can be refused if the current folder, or one higher up, resembles a bare git repository that may not be yours. A file named HEAD or .git in those folders that may not be yours has the same effect. Both refusals open with ``Couldn't run `<command>` for <name>``.